An engineer at an implant maker has only a drug trial's summary as a model, and fields such as dose and route make no sense for his product. The clinical-trial-protocol skill in Anthropic's anthropics/healthcare repository supports both devices and drugs, and its Synopsis table (Section 1.1) treats them differently in two rows. The Phase row states "Phase 2" or "Phase 3" for drugs and "N/A" or "Pivotal Study" for devices. The Description of Study Intervention(s) row gives name, dose, route and frequency for a drug, with the example "Pembrolizumab 200 mg IV Q3W". For a device it gives the name, the classification and a brief description of intended use. In either case Claude is told to include a description of the comparator or control.